A backend engineer at a recruiting firm is writing the endpoint that Zoom will call when a live meeting stream opens, and he wonders whether to finish his work before replying. The Zoom plugin's RTMS webhooks reference, in Anthropic's knowledge-work-plugins repository, says to reply first. The handler sends HTTP 200 at once and handles the event asynchronously after that:

```javascript
app.post('/webhook', (req, res) => {
  res.status(200).send();  // IMMEDIATELY!
  handleRTMSEvent(req.body);
});
```

The reference marks the opposite order as wrong, because Zoom may retry while it waits for an answer:

```javascript
app.post('/webhook', async (req, res) => {
  await heavyProcessing(req.body);  // Zoom may retry while waiting!
  res.status(200).send();
});
```

A retry opens a second connection that displaces the first, since each stream allows only one.